**`sessionStatusLine.platformOverrides ignored`**

`sessionStatusLine.platformOverrides ignored` is a message that Claude Desktop on third-party (3P) writes to `main.log` when the installed version is earlier than 4.16336.0. It concerns the `sessionStatusLine` key, which sets up the status line, the one line of an organization's own text shown above the message box in the Claude and Code tabs. The fix is to update Claude Desktop on the device that logged the message.